`sandbox.excludedCommands` is a key in a user's own Claude Code settings. In a Claude Desktop Code session where the shell-command sandbox is running, a command that matches this setting runs unsandboxed, outside the network and filesystem limits that `allowedEgressHosts` and `allowedWorkspaceFolders` produce. The command still goes through Claude Code's regular permission flow before it executes.